**Q: I turned on text codes for Claude through the website. That only affects the website, and it's a one-time check, correct? I use the desktop app and the Console a lot.**

Both assumptions are mistaken. With two-step verification by text message on, you enter a code every time you sign in with your email, Google, or Apple, and that includes Claude Desktop, Claude Mobile, and the Claude Console. After the usual sign-in, a "Confirm it's you" screen appears; type the texted code there and click "Continue." The exception is signing in through your organization's single sign-on (SSO), which doesn't ask for a texted code.